**Which helper to reuse in the Anthropic Ruby SDK**

Adding a response path to the Anthropic Ruby SDK means threading it through the `unwrap` step for structured-output parsing, which is `parse_input_schemas!`. Loading an optional gem follows the lazy `require` found in the Vertex client. Reading a value from either a hash or a model goes through `Runner#read_field`, and serializing a tool or deriving its API name goes through `Helpers::Messages.distill_input_schema_models!` and `tool_api_name`. All four cases apply a rule from the repository's CLAUDE.md contributor guide: "New siblings follow the existing shape."